**Troubleshooting: List RBAC Role Permissions in the Claude API**

These entries cover `GET /v1/organizations/rbac_roles/{rbac_role_id}/permissions`, which lists what an RBAC (role-based access control) Role grants. The RBAC Roles API is limited to Claude Enterprise organizations.

**My request fails and I want a baseline to compare against.** Check it line by line against the reference curl command:

```bash
curl https://api.anthropic.com/v1/organizations/rbac_roles/$RBAC_ROLE_ID/permissions \
    -H 'anthropic-version: 2026-10-21' \
    -H "Authorization: Bearer $ANTHROPIC_API_KEY"
```

**Is the version header required?** No. The `anthropic-version` header is optional on this endpoint, and the command above sets it to `2026-10-21`.

**My parser expects an array and finds an object.** On HTTP 200 the body is a JSON object, and the list of permissions is nested under `data`. Its two sibling fields at the top level are `has_more` and `next_page`.

**Some permissions have no `organization_id`.** That field belongs to permissions that apply to an organization. Their `resource` object pairs `"type": "organization"` with the organization's UUID:

```json
{
  "organization_id": "3c4f5e6d-7a8b-49c0-9d1e-2f3a4b5c6d7e",
  "type": "organization"
}
```

Resources of another type have different fields. A `connector` resource has a `connector_id`, for example, and an `all_connectors` resource has only its `type`. Read `resource.type` before looking for an identifier.

**The call returns an error status.** Look at `error.details.error_code` in the response body. The codes `organization_type_not_supported` and `parent_organization_required` come with HTTP 400, and `rbac_role_not_found` comes with HTTP 404 when no role has the given ID. General HTTP errors can also occur.